**Keeping secrets out of the Claude apps gateway config file**

No credential is written into the `gateway.yaml` of the example AWS deployment of Claude apps gateway (a sample, not a supported production setup). Each one is a placeholder that the gateway fills when it boots. ECS supplies environment variables, read through `${VAR}` expansion, with names such as `GATEWAY_JWT_SECRET` and `GATEWAY_POSTGRES_URL`. EKS supplies files under `/secrets`, such as `/secrets/jwt-secret`, read through `${file:...}` expansion.

```yaml
client_secret: ${OIDC_CLIENT_SECRET}                 # ECS
client_secret: ${file:/secrets/oidc-client-secret}   # EKS
```